`citations` is present on some `text` blocks of a Claude Messages API reply and absent from others. When `claude-opus-5-6` answers from `search_result` blocks, connecting text has no such field, while statements drawn from your content have an array of `search_result_location` objects. Read all blocks in the assistant `content` to get the whole answer.

```json
{
  "role": "assistant",
  "content": [
    { "type": "text", "text": "\n\n**Available plans:** " },
    {
      "type": "text",
      "text": "Acme Dashboard is available on the Starter plan at $10 per user per month and the Enterprise plan with custom pricing.",
      "citations": [
        {
          "type": "search_result_location",
          "cited_text": "Acme Dashboard is available on the Starter plan at $10 per user per month and the Enterprise plan with custom pricing.",
          "source": "https://docs.company.com/pricing",
          "title": "Pricing Plans",
          "search_result_index": 1,
          "start_block_index": 0,
          "end_block_index": 1
        }
      ]
    }
  ]
}
```